Planning his reviewers' week, a research director needs to know how big the finished first-time report on a company will be.

Anthropic's initiating-coverage skill, from the equity-research plugin in anthropics/financial-services, fixes the size in the specifications for Task 5 (Report Assembly). The report is a professional DOCX file with clickable hyperlinks. It runs 30-50 pages, with 30 as the minimum. The word count is 10,000-15,000, with 10,000 as the minimum. It embeds 25-35 charts as images and contains 12-20 tables. The document gathers all earlier work, including the 6-8K words of company research, every chart and every financial table. The repository says its agents draft work product for review by a qualified professional and stage every output for human sign-off, so the director should budget reading time for at least 30 pages.